A plugin for a note-taking app switches features on according to what the chosen Claude model can do. Its author wrote `if caps.structured_outputs:` and expected a plain true or false at that spot.

In the Claude Models API, `capabilities` is a nested structure. Its entries include `image_input`, `structured_outputs`, `thinking`, `effort` and `context_management`, and the yes/no answer for a feature is the `supported` flag at the leaf, meaning the very end of the path. Some paths are short and others go several levels down. The Python SDK version, guarded because `capabilities` may be `None`:

```python
m = client.models.retrieve("claude-opus-4-8")
if caps := m.capabilities:
    caps.structured_outputs.supported
    caps.context_management.supported
    caps.effort.max.supported
    caps.thinking.types.adaptive.supported
```

Each toggle in the plugin should read a path that ends in `.supported`.